Rafael is reviewing a teammate's Python code for a hotel concierge bot that uses Claude on Amazon Bedrock. He notices that it appends a guest's first question, displays the answer, then appends the guest's second question without ever recording the answer. The list ends up with two guest messages back to back.

That list breaks a rule of the API. Each message has a role, either "user" for the guest or "assistant" for Claude, and the roles must alternate: user → assistant → user → assistant. Two user messages in a row are never allowed, and neither are two assistant messages in a row.

Rafael's fix appends Claude's reply between the questions:

```python
messages = [
    {"role": "user", "content": [{"text": "What's 1 + 1?"}]},
    {"role": "assistant", "content": [{"text": "1 + 1 is 2."}]},
    {"role": "user", "content": [{"text": "And 3 more?"}]}
]
```